**Q: I'm new to this. Which version of Anthropic's Java library first worked with Claude 3.7 and the thinking feature?**

Version 0.4.0 of the Anthropic Java SDK added both. Released on 2025-02-24, it had a single API feature: Claude 3.7 together with support for thinking. Versions before it, including 0.3.0 from three days earlier (2025-02-21), came before that addition. Related thinking features reached the Java SDK in later releases. Version 2.10.0 (2025-10-29) added the ability to clear thinking in context management, and version 2.13.0 (2026-02-05) added Claude Opus 4.6 and adaptive thinking. For the original thinking support, though, 0.4.0 is the starting point.